Putting your client ID in `aud`, or signing the JWT inside your own app, does not produce a valid credential for the Claude Platform OAuth beta. `auth.claude.com` expects a JWT signed by your identity provider and checks it against the keys registered for that issuer. The issuer URL in `iss` must match its Workload Identity Federation registration exactly. The single audience comes from your app's settings and is not the full URL of the endpoint being called. This scheme is a variation of the RFC 7523 method `private_key_jwt`.